A beekeeping logbook app is choosing between two designs: have Claude return each hive inspection as fixed-shape JSON, or give Claude a tool with tightly checked arguments. The developer wonders whether anything is kept afterwards, and whether the designs differ on that point.

They don't differ. Structured outputs (the first design) and strict tool use (the second, enabled with `strict: true` on a tool) run through the same grammar pipeline, and one zero data retention (ZDR) status covers both. That eligibility is qualified. Prompts aren't stored, and neither are Claude's outputs. One item is cached: the JSON schema, for up to 24 hours since it was last used. For the logbook, that means the schema describing an inspection can sit in the cache while the notes themselves do not. Restrictions apply to Covered Models.